Staff at a hotel chain ask an internal assistant about the same brand standards guide all day, and the app re-encodes that PDF for every question. The developer would rather upload it once and point to it afterward. The assistant runs Claude on Microsoft Foundry.

Pointing to an uploaded file is what the Files API offers: the upload yields an ID, and the `document` block in a message references it as `file_id`. In Python, with `file_upload` as the result of the upload, the block looks like this:

```python
{
    "type": "document",
    "source": {"type": "file", "file_id": file_upload.id},
}
```

Microsoft Foundry attaches a condition to it. `file_id` sources need a Hosted on Anthropic deployment, so the developer should confirm the deployment type before removing the encoding code. PDF support on Microsoft Foundry is otherwise available for all models, through the Messages API.